Discovery is where the tool search tool's job ends. On the Claude API it locates deferred tools but leaves their execution to the application. Take a request to `claude-opus-5-6` with the message "What is the weather in San Francisco?" and a `get_weather` tool marked `defer_loading: true`. The model searches the catalog, finds `get_weather` and calls it, and the response ends with `stop_reason: "tool_use"`. The application then runs the tool and returns a `tool_result`.